A candidate has an engineering interview next week at a European health technology company and wants to explain, in a few sentences, who its customers are and what the software does for them.

Anthropic's Claude Code case study of Doctolib gives that profile. Doctolib is a large healthcare company in Europe, active since 2013, and it serves 580,000 health professionals and 90 million patients. For practitioners, the platform acts as an operating system that organizes their workflows through electronic health records, diagnostic support, prescription management and AI-powered clinical solutions. Its patient management tools handle scheduling, teleconsultation and practice operations. For patients, the case study says, Doctolib simplifies access to care with secure, proactive health management. The candidate can therefore describe two audiences, professionals and patients, and attach a figure to each.